A developer at a freight company has a prompt that reads delivery notes, and the cheapest Claude model she tested gets too many of them wrong. Her first thought is to request budget for a larger model. Claude Academy's Introduction to Evals course recommends a different first move. When a model scores below your accuracy floor, meaning the minimum eval score you require before you use a model, read its failures and fix the prompt before paying for a bigger model. The reason is cost and speed. A bigger model raises the price of every request she sends after the switch, while a prompt change takes a few minutes and can be tested right away. She should read the failed cases, edit the prompt, and rerun the same cases before she asks for more money.